**When I ask Claude for my income statement through the Pennylane connector, I assume Claude adds up the ledger lines itself. Correct?**

That assumption is mistaken, according to the Pennylane connector's listing in the claude.com marketplace. The listing says: "Figures come straight from Pennylane's ledger, computed server-side, so Claude doesn't recalculate amounts itself." Server-side means the calculation happens on Pennylane's end before the numbers reach Claude. By that account, the amounts Claude receives for reports such as the trial balance, income statement or balance sheet are those the Pennylane accounting platform has already worked out from its own ledger.